**I've used Concentriq LS for a while and our material is organized into folders and image sets. Does the Claude plugin have tools that follow that structure, or does it only deal with individual images?**

It has tools for that structure. The Concentriq LS plugin for Claude provides a "get" tool and a "list" tool for each of three kinds of grouping. Folders are covered by `get_folder` and `list_folders`. Image sets have `get_image_set` and `list_image_sets`. Image set groups have `get_image_set_group` and `list_image_set_groups`. These six tools appear in the plugin's Claude marketplace listing alongside image tools such as `list_images` and `get_image_metadata`. The listing describes the plugin as a way to search, annotate, and get insights on pathology images, and it names folders among the things Claude can search.